**If I save the GitLab connector, is it off until I enable it per channel?**

*I was planning to save it in Claude Tag first and then decide which channels get it.*

That order doesn't work the way you expect. In Claude Tag, the first credential you add for a service such as GitLab from the **Claude's connectors** tab is on in every workspace and every channel as soon as you save it. There is no off-by-default period for that first credential.

If you want GitLab available to fewer places, look into where a new connector applies and settle its reach before you click **Connect**. If organization-wide access is what you want anyway, saving the connector is all it takes.